**Pairing session: two engineers write an agent loop for tool search**

*Noor is building on the Claude API with the built-in tool search tool, which finds deferred tools on Anthropic's servers. Teo reads over her shoulder.*

**Noor:** The response holds two calls: a `server_tool_use` for the search and a `tool_use` for `get_weather`. I'll answer both.

**Teo:** Answer `get_weather` only, with a `tool_result` in a user message. Sending one for the `srvtoolu_...` ID gets the request rejected.

**Noor:** Then I can drop the search blocks from history.

**Teo:** Leave them. The assistant content goes back exactly as it arrived, including `server_tool_use` and `tool_search_tool_result`.

**Noor:** Can I at least shrink `tools` to the one Claude found?

**Teo:** Send the same array as before, meaning the search tool and every deferred definition. The `tool_reference` blocks, which point at discovered tools, are expanded wherever they appear in the conversation. That is why Claude can reuse `get_weather` five turns from now without searching again.

**Noor:** My error handler catches failing status codes. Is that enough?

**Teo:** It catches half. Deferring every tool, or referencing a tool with no definition, gives a 400 `invalid_request_error`, and the request isn't processed. A search that breaks while running comes back as a 200, with the error inside the `tool_search_tool_result` block.

**Noor:** And when no tool fits?

**Teo:** You receive a normal `tool_search_tool_search_result` whose `tool_references` array is empty. The API doesn't count that as a failure.